**Does sending a `failed` result kill my running job? And what should it say?**

It kills nothing. On the Claude API, a `failed` result for an async tool call only tells Claude that the call has ended. Your own code has to stop the actual work.

Build the `content` in three parts, in this order: whatever identifies the work (such as the job ID), any output not yet sent, and the closing text `This tool call was stopped before it finished. Its outcome is unknown.`

```json
{
  "type": "tool_result",
  "tool_use_id": "toolu_01",
  "content": "Job 12: FAILED test_login. This tool call was stopped before it finished. Its outcome is unknown.",
  "status": "failed"
}
```